Between back-to-back meetings, a firm's managing partner has two minutes to learn where a household's portfolio stands. She reads the Executive Summary of a drift analysis from the portfolio-rebalance-review skill in Anthropic's Claude for Financial Advisors plugin.

The skill's template limits that summary to three or four sentences: where the household stands against its reference (the policy, model or bands it is measured against) and the one or two differences that matter most. Each difference is described as within or outside that reference, never good or bad, or as "no stated reference on file". The first sentence names the reference exactly as the drift table labels it. If a draft rebalance plan follows, a clause says so and names the sleeves (portfolio segments) it addresses, without further detail. The summary makes no suitability call and says nothing the tables do not support.